Before anyone starts preparing an organization to offer Enterprise Frontier Safeguards (EFS) on Claude Platform, Anthropic has to approve the company, and being approved doesn't guarantee that the company may offer EFS for a promptable offering. With approval in place, all the setup work is done inside the organization through which customer traffic runs. The person who does it needs to be an Organization Admin.